Retry logic that gives up as soon as a server advises against retrying can leave a Plugins API upload on Claude Platform in an unknown state. After a `5xx` from Create a plugin or Create a version, you should still find out whether the first attempt was stored, by resending the create or by comparing versions. The server's advice targets only a repeat made with no check. That advice arrives as the response header `x-should-retry: false`.